**Q: Eddie AI export options? MP4 only?**

MP4 is one option among several. The Eddie AI plugin's listing in the Claude marketplace names two kinds of output. You can export the timeline, which is the arranged sequence of the edit, to Premiere, DaVinci Resolve or Final Cut Pro and finish the cut in that program. Alternatively, you can render an MP4 video file. An editor who wants to keep working on the cut would take the timeline export, while someone who wants a video file would render the MP4. The plugin's listed tools include `export_edit` and `export_selects`.